At month end, a staff accountant posts adjusting entries, records bank items, adds the equipment a client bought, and sometimes removes an entry made in error. She asks which of these an agent could be given through a Xero plugin for Claude.

The tool list of Meridian Connector for Xero, a Claude marketplace plugin for delegating client accounting work to Meridian Starter, covers ledger and asset work. For the ledger, it includes `create-account`, `create-bank-transaction`, `create-manual-journal` and `delete-manual-journal`. For assets, it includes `create-fixed-asset` and `create-fixed-asset-type`. For tracking, it includes `create-tracking-category` and `create-tracking-options`. Manual journals thus have both a create tool and a delete tool, which matches her need to post and to remove entries. Month-end close is one of the example uses named in the plugin's listing, and her firm decides for each client whether ledger access is read-only or read-write.